**Q: Got a 404 fetching a cloud session transcript through the Compliance API. Where do I look to learn whether it will ever work?**

Use the remote session list:

```text
GET /v1/compliance/apps/sessions/remote
```

After a `Remote session not found.` response, confirm your `cse_...` ID against that list and read the session's `status`. A session marked `pending` hasn't started and has no transcript yet, so retry the messages request once it leaves that status. If the session no longer appears in the list, it has been deleted and its transcript is not retrievable, so further retries are pointless. The same 404 also comes back for a session that belongs to an organization your key cannot read.